A podcast-transcript summarizer branches on the error `type` that the Claude API returns. The developer finds that two failures with different causes share one `type`, and starts comparing message text to separate them.

Some Claude API errors include a more exact signal: an error code at `error.details.error_code`. A single `type` can cover several causes, and the code names one. For instance, a Messages API 429 `rate_limit_error` caused by the monthly spend cap carries `enforced_spend_limit_reached`.

Not every error has a code, and new codes can be added, so the handler works in two layers:

1. Read `error.details.error_code` and act on it if the value is one the app knows.
2. If the code is absent or unfamiliar, handle the error by its `type` or HTTP status.

The full list of codes is under `ErrorDetails` in the Claude API reference.